Cowork transcripts follow their own retention rule in Claude Code. Once a local Cowork session is closed, Claude Code doesn't delete its transcripts at any age. Claude Desktop can still delete them, for example under the HIPAA configuration. The rule differs while the session is open: Claude Code can then delete transcripts that the session no longer uses, such as when `cleanupPeriodDays` from managed settings is in effect in that session.